An organization on the Claude Enterprise plan may want its chats and projects removed after a set length of time instead of being stored indefinitely, which is the default. The setting for this is called custom data retention controls. It governs how long Claude keeps conversation data and project data, it is limited to Enterprise plan customers, and configuring it requires the Primary Owner or Owner role. Deleted data cannot be recovered.